After a game studio's tools programmer pasted the entire lore bible into his agent's instructions, the script began crashing on Linux with `Argument list too long`. A colleague on Windows hit trouble with a much shorter version.

The Python Agent SDK passes a string `system_prompt` on the argv (the command-line arguments) of the Claude Code CLI subprocess, so operating system limits apply before any API request is sent. On Linux, a single argument longer than roughly 128 KB fails at process spawn with that error. Windows caps the whole command line at roughly 32 KB, so the string form fails at a lower threshold there.

Large prompts belong in `SystemPromptFile`, which loads the text from disk and maps to the CLI's `--system-prompt-file` flag:

```python
from claude_agent_sdk import ClaudeAgentOptions

options = ClaudeAgentOptions(
    system_prompt={"type": "file", "path": "prompts/lore.txt"},
)
```